An integration developer is writing code for the Anthropic TypeScript SDK that copies a response object. His draft types out every field name by hand, and a colleague asks what happens when the API gains a field next month.

Most of anthropics/anthropic-sdk-typescript is generated from the OpenAPI spec, and its `CLAUDE.md` prefers those generated types to hand-written copies. It also prefers code that passes through whatever it doesn't handle, so that the code needs no complete list of generated fields, variants or names.

Sometimes a hand-written list can't be avoided. Then it needs a tripwire test, which compares the list with the generated type and fails when they drift apart, but only where a missed member would cause a bug. A new field being dropped quietly is the guide's example. The developer first tries rewriting his code to pass unknown fields along.